**Q: Setup steps for the copilot-kit-ag-ui finance assistant quickstart, in order?**

There are five for this demo in anthropics/claude-quickstarts, which connects a Claude Managed Agent to a CopilotKit chat interface.

1. Check Node. `node --version` must report 22 or newer.
2. Check credentials: an `ANTHROPIC_API_KEY` or an `ant auth login` profile.
3. Install with `npm install`, run from the quickstart directory, which is an npm workspace root.
4. Provision the agent and its environment with the `ant` CLI.
5. Start the development servers.

The commands look like this:

```sh
node --version
npm install
ant apply --yes agents environments
npm run dev
```

The `--yes` flag is in the CLAUDE.md version of the command because Claude Code has no terminal for the confirmation prompt that `ant apply` shows.